Stronger education, better health outcomes, and enhanced governance are the three aims that an unnamed speaker sets for national-level AI solutions in Rwanda. The speaker says the work should emphasize "our context" and calls the partnership with Anthropic an important milestone in the country's AI journey. Anthropic displays these remarks as a testimonial on its Claude for government page.